The token copied from the Claude Console is not written into the Docker Compose file of the MCP tunnels quickstart (Claude Platform, research preview). The file lists only the variable name `TUNNEL_TOKEN`, and the value comes from the environment. The service that takes it also sets its network mode to the proxy service and runs against port 8080, the port in the proxy's `listen_addr`:

```yaml
command: tunnel --no-autoupdate run --url http://localhost:8080
environment:
  - TUNNEL_TOKEN
network_mode: "service:mcp-proxy"
```

That service uses the digest-pinned `cloudflare/cloudflared` image and is named `cloudflared`.